**My draft summary for management lists the scores from each winning round of our Claude cost-reduction search. Anything wrong with that?**

Yes, those figures will look better than the real result. Per-round selection scores come from the very data that chose each winner, and three sequential selections made that way overstate the combined win. Replace them in the headline with the number from the final joint confirm, the pre-registered run (Step 5 of the search order) that tests the complete model, prompt and effort configuration against the quality-band, cost-margin and mechanism gates. Expect some shrinkage when moving from the selection split to held-out cases, and report the confirm's figure even if it is less impressive.